A chess-coaching tool treats everything Claude sends as one run of words. Its developer wants to route Claude's reasoning to a side panel and the advice to the main board view.

A streamed Claude API response may contain text, thinking blocks (Claude's reasoning) or tool use, and each type needs its own handling. In the Python SDK, looping over the `client.messages.stream()` object itself yields events, and `event.type` tells the code which branch to take.

```python
with client.messages.stream(
    model="claude-opus-5-6",
    max_tokens=64000,
    thinking={"type": "adaptive", "display": "summarized"},
    messages=[{"role": "user", "content": "Evaluate 1. e4 c5"}]
) as stream:
    for event in stream:
        if event.type == "content_block_start":
            print("\nnew block:", event.content_block.type)
        elif event.type == "content_block_delta":
            print("piece:", event.delta.type)
```

A `content_block_start` event opens a block, and `content_block_delta` events carry its content. With those two branches, the coach can send thinking and text to different panels.